A homework-help service sends answers to students by text message. A question about fractions comes back containing `\frac{}{}` and dollar signs, which a phone's messaging app shows literally. The developer has been writing code to strip the symbols out.

Those symbols are LaTeX, a markup notation for typesetting math. Claude's latest models (the guidance covers current ones, including Claude 4.6 and later) default to LaTeX for mathematical expressions, equations and technical explanations. To get plain text, add this to the prompt:

```text
Format your response in plain text only. Do not use LaTeX, MathJax, or any markup
notation such as \( \), $, or \frac{}{}. Write all math expressions using standard text
characters (e.g., "/" for division, "*" for multiplication, and "^" for exponents).
```

The instruction names the notation to avoid and supplies replacements, so three quarters is written 3/4 and x squared is written x^2.